A recording studio wants its session-booking agent's past conversations on its own servers, next to the rest of its business records. The developer has been running only the agent's tool containers in-house and can't find any history there.

That setup is self-hosted sandboxes for Claude Managed Agents: you host the sandboxes and Anthropic runs the rest. Anthropic stores the transcripts, meaning each session's history, until you delete them, and legacy zero data retention (Legacy ZDR) doesn't cover them.

What fits the studio's goal is self-hosted Claude Managed Agents, where you run the server, its database, and the sandboxes, and you store each transcript yourself. Access is requested through your Anthropic account team. The conversation still leaves the studio's servers, because model calls carry it to the inference provider. What's retained from those calls depends on that provider's terms.